A product designer filed a request for the agent to build an app and wants to click through the result. She asks where the link will show up and what produces it.

In the archived riv2025-long-horizon-coding-agent-demo repository, the URL is posted to her GitHub issue. A push to `agent-runtime`, the branch that receives the current build's output, triggers two GitHub Actions workflows. `deploy-preview.yml` builds the generated app, deploys it to S3/CloudFront and posts the URL to the issue.

The same push starts `deploy-infrastructure.yml`. This workflow runs CDK synth/test/deploy, writes `deploy-state` to SSM (AWS Parameter Store, used for state coordination) and triggers the frontend build. She should allow some time, since the onboarding guide says the agent takes 20-30 minutes before its first commit.